In a programmatic tool calling exchange on the Claude API, `stop_reason: "tool_use"` means that the work is unfinished. Programmatic tool calling has Claude's code call your tools from a code execution container, and at this stop that code is paused. It completes only after you return the tool result. The response includes a `container` ID along with a `tool_use` block, and the block's `caller` field identifies which code execution run called the tool.